A fix is committed only at the end of a six-item checklist, because the coding agent in the AWS re:Invent 2025 demo is told never to assume that a fix worked. It first removes or comments out its debug logs, then tests the specific issue and the functionality related to it. Checking for side effects and running integration tests come next, and committing the working solution is the sixth item. The checklist is "Verification After Fixes", which closes the seven-step framework in `prompts/DEBUGGING_GUIDE.md` of the archived anthropics/riv2025-long-horizon-coding-agent-demo repository.